**Questions about maintaining a grant in Claude Enterprise**

A grant is a program that Anthropic issues to an organization after approving its application. On Claude Enterprise plans, members get it through a custom role assigned to their groups.

*How do I know that the assignment worked?*
Check two pages. Under Organization settings > Roles, the role displays "Grant role." Under Organization settings > Grants, the grant has a section that lists its requirements.

*Are the requirements the same for every grant?*
No, they depend on the grant. Data retention and a member cap are two examples of what the section can list.

*My role says "Grant withheld." What does that mean?*
That label, like "Action required" on the Grants page, signals that the grant isn't in effect for a role or is on hold. Open Grants and resolve whichever requirements aren't met. If you find nothing to fix, your Anthropic account team is the next step.

*What if the problem is the member cap?*
For grants that have a cap, the role editor warns when a role will exceed it, and everyone in that role loses access until the cap is restored. Shrink the membership of the groups in the roles that carry the grant.

*A colleague has moved to another team. How do I remove only her access?*
Take her out of the groups assigned to the role.

*How do I withdraw the grant from the whole role?*
An Owner or Primary Owner edits the custom role, clears the grant's box in the Grants section of the Models tab, and saves. Roles that Anthropic created are an exception, because their grants are read-only.